Two tools, `search` and `fetch`, make up the whole tool list on the Claude marketplace page at claude.com/marketplace/plugins/netdocuments. They belong to a plugin whose stated purpose is letting users look up documents held in their NetDocuments repository and retrieve them from within Claude. The plugin that supplies this pair of tools is called NetDocuments.